Two kinds of record matter to the engineer running a parts-reordering agent for an auto shop chain: the agent's routine work, and any change to the stored logins it uses or to its outbound notifications. He assumed that everything agent-related would be filed under one heading in the AWS audit trail.

With Claude Managed Agents on Claude Platform on AWS, AWS CloudTrail divides the IAM actions. Vault actions and webhook actions are Management events, the class for control-plane operations. They sit there because they hold secrets, namely vault credentials and webhook signing secrets, and they benefit from default-on audit logging. The remaining Claude Managed Agents actions are Data events, the class for high-volume, data-plane operations. He should look among Management events for credential and webhook changes, and among Data events for the rest of the agent's activity.